Before deep debugging of a web integration built on Zoom's Video SDK, a developer can run through a short set of preflight checks. One such set ships with a Claude plugin that helps plan, build and debug Zoom integrations. That plugin is the Zoom plugin, found under `partner-built/` in Anthropic's knowledge-work-plugins GitHub repository. Within its video-sdk skill, the file `skills/video-sdk/web/RUNBOOK.md` holds the checks under the title "Video SDK Web 5-Minute Preflight Runbook".